**Confirming that Claude Code is talking to Google Cloud**

After setting environment variables for Google Cloud's Agent Platform (previously Vertex AI), a user wants proof that Claude Code picked them up. The evidence is four lines: `API provider` reading `Google Vertex AI`, plus `GCP project`, `Default region` and `Model` carrying the project ID, region and resolved model. Should the provider line be absent, the process never received the variables, so they need to be exported in the shell where `claude` was launched or placed in the settings file's `env` block. All four lines appear by starting Claude Code and running `/status`.